`sandbox.filesystem.denyRead` is the Claude Code setting to use when a global git configuration file contains a secret. Under the `permissions.blockReadsOutsideWorkingDirectories` block (v2.1.257 or later), Claude Code re-opens files such as `~/.gitconfig` to sandboxed commands so `git` keeps your settings. Should one of those files hold something like an `http.extraHeader` token, list its path in `sandbox.filesystem.denyRead`. Any `denyRead` entry covering a file always wins over the re-open.